**Q: First time running `claude plugin eval`, and it stopped to ask "Trust this plugin directory?" What am I agreeing to if I say yes?**

Claude Code shows `Trust this plugin directory?` when the eval targets a directory you haven't trusted yet, and it asks before loading anything from that directory. The answer can cover more than the one folder. Inside a git repository, a yes trusts the whole repository rather than only the plugin's directory. That trust also applies to interactive Claude Code sessions, not just to evals. Since `claude plugin eval` loads the plugin's skills, hooks, and agents and runs on your machine as you, answer yes only when you trust the plugin and the repository that contains it.